To give team members a Claude connector automatically, an admin chooses an Identity source (the Connect step), picks who gets the connector (the Roles step), selects the permissions Claude can request (the Scopes step), and clicks "Save & turn on." The flow begins in Organization settings > Connectors, on the chosen connector's Configuration tab, with the "Set up" button beside Managed authorization. Completing it enables Enterprise-managed auth, a Team and Enterprise plan feature, for that connector.